A recipe-scaling app crashes at startup right after its `anthropic` package moves to version 2.0.0. The traceback ends in a `ValueError` on this line:

```python
client = Anthropic(api_key=key, auth_token=token)
```

In Anthropic's Python SDK v2, which uses Claude API version `2026-10-21`, a client's credential is one of `api_key`, `auth_token`, `credentials`, `config` or `profile`. Passing two or more raises `ValueError`, whether in the constructor or in a single `copy()` or `with_options()` call. A value of `None` doesn't count, so an unused argument can stay if it is `None`. The developer keeps the key:

```python
client = Anthropic(api_key=key)
```

The app's tests also need a look. Python SDK v1 raised `TypeError`, and only when two of `credentials`, `config` and `profile` were given, so a test expecting that exception should now expect `ValueError`.